**Q: I'm reviewing our Compliance API feed for the first time and see IDs starting with `apr_`. What's an agent proxy "rule", and how do I spot new ones?**

An agent proxy rule decides what happens to a session's outbound requests that match it. Each rule belongs to an agent proxy profile, whose policy applies to Claude Code sessions in the scope it is bound to. When a rule is created, `GET /v1/compliance/activities` records a `ccr_agent_proxy_rule_created` activity. Its `rule_id` identifies the new rule (for example `"apr_01HX..."`), and its `profile_id` identifies the profile it belongs to (for example `"capp_01HX..."`). Filter for it as shown below, and keep paging until `has_more` is `false`.

```
GET /v1/compliance/activities?activity_types[]=ccr_agent_proxy_rule_created
```